Claude Cowork doesn't require stopping a task in order to change devices. After starting a task on any device, the user opens the same conversation on another one to check progress, answer questions, or redirect the work, then picks up the finished output wherever they are. For example, a user can ask about a dashboard in the Claude in Chrome side panel and later open that conversation on desktop to work with the downloaded files. A notification arrives on the user's phone when a task finishes or needs input.